The night before a demo, Yusuf wants his wedding-venue finder, built on the Claude API, to use a catering company's hosted tools. He has the address of the company's remote MCP server, a service that offers tools remotely through the MCP protocol, and he is tempted to plug it in and read the fine print later.

Claude Platform's guidance puts the reading first. Before connecting to any remote MCP server through the Anthropic MCP connector API, a developer should review two things: the security practices of that server and its terms. The connection should go ahead only if the server is one the developer trusts. So Yusuf opens the caterer's security information and terms tonight and decides from what he finds. The check applies to each server separately, which means a florist's server added next month gets its own review.